**If I close Claude Code and come back tomorrow, does it remember anything about my project?**

Every Claude Code session starts with a fresh context window, so nothing carries over through the context window itself. Knowledge crosses from one session to the next through two mechanisms. The first is CLAUDE.md files, which are instructions that you write to give Claude persistent context. The second is auto memory, a set of notes that Claude writes for itself based on your corrections and preferences. If you want tomorrow's session to know your build command or your naming conventions, put them in a CLAUDE.md file. With auto memory turned on, Claude can also pick up corrections you gave it earlier without you recording them by hand.